**Where is Claude supposed to find the reason a line moved when it runs the variance-commentary skill from anthropics/financial-services?**

In the activity behind the line, reached through the internal-gl MCP. The variance-commentary skill, part of Anthropic's month-end-closer plugin, calls the one-sentence reason for a movement the driver, and it tells Claude to source that driver from underlying data. It names four kinds of activity to look at: the journal-source breakdown, the vendor mix, the headcount delta (the change in headcount), and volume × rate. What that activity shows becomes the basis for the Driver column of the commentary table. If the data does not make the driver clear, the skill has Claude write "driver unclear — flag for controller" rather than invent one.